Cloud session users who need to check whether GitHub access is set up can open Settings › Connectors › GitHub. As added in the Claude Code 2.1.282 changelog, that location reports if the app is installed and can be reached for their account, and offers steps for connecting, installing or reconnecting. The app whose status is reported there is the Claude GitHub App.